Claude is used by product managers at Canva to develop prototypes of new features and to explain concepts visually to engineers or designers, a use case that Anthropic's customer story calls product visualization. Samantha Garrett, head of Canva's internal AI Solutions team, relayed one product manager's comment: "Claude has allowed me to create prototypes I wouldn't have attempted otherwise, giving me a visual way to communicate my ideas to the team."